**Advisor tool: availability and data handling**

The advisor tool, through which an executor model consults a higher-intelligence advisor model mid-generation, has beta status on three platforms: the Claude API, Claude Platform on AWS, and Claude Models on Google Cloud (Anthropic managed). It is eligible for zero data retention (ZDR), with restrictions that apply to Covered Models. The advisor model's output is returned in the API response, and nothing is stored server-side after that response.